**How to try out a rule in Claude Tag and then make it a channel instruction**

Claude Tag keeps feedback in two places. Memory is a set of notes Claude can use in later threads, and channel instructions are rules a person writes for the channel. Memory can hold a rule more loosely than instructions do, which makes it the quick place to test one.

1. **State the rule in the channel.** Tell Claude "keep replies under six lines". Claude saves the rule to memory and follows it. To be explicit that something is meant for the channel going forward, use this form, which suits corrections, preferences, and the reason behind a decision:

   ```
   @Claude remember for this channel: keep replies under six lines
   ```

   A correction said once in a thread, with no mention that it applies from now on, tends to keep coming up.

2. **Watch the results** over later threads. Update the note or restate it if the change doesn't land right.

3. **Open the channel's settings page** once the rule has settled. Select the Configure link under any Claude reply.

4. **Add the rule to the channel instructions.** By default, anyone in the channel who is a member of your Claude organization can edit them. The same people can change Respond automatically, the setting on that page that controls whether Claude replies without being tagged.

5. **If the page is read-only,** an admin has restricted editing for members. Ask whoever manages Claude Tag for the channel to promote the rule for you.

6. **Test in a fresh thread.** Instruction edits apply to new threads, so start one to check the change.